**I was going to pass Slack's own channel ID straight into the Claude Tag retrieve call. A colleague says that's the wrong identifier. Who's right? We're on Enterprise Grid, if it matters.**

Your colleague is. Reading a channel through the Claude Tag API (beta, Claude Enterprise organizations only) takes the channel's `slch_` ID, such as `slch_011CZkZmRt4vNq8sHbYw2KdX`. You get that ID from a lookup by Slack ID.

The Grid does matter: in a Slack Enterprise Grid, also try the lookup with the Grid's ID. If nothing is found, read the channel's workspace with inherited values instead. A channel that isn't set up stores no settings of its own, so it follows its workspace.